A grant writer keeps a text file of pasted excerpts from old conversations, so that she can remind Claude what they decided about last month's proposal. On Claude Desktop on third-party (3P), version 19.56994.0 or later, she can drop the file. Claude in Chat can search and read the user's other chats and tasks on the device, so she can ask, "What budget split did we settle on for the library proposal?"

Claude reads without asking first, and what it reads becomes part of the conversation, which goes to the inference provider. Code sessions aren't reached.

The user or the administrator can turn this off. An administrator does so for everyone by adding these names to `disabledBuiltinTools`:

```json
[
  "mcp__session_info__list_sessions",
  "mcp__session_info__read_transcript"
]
```

The second name also removes project chats.